During QA of a meal-planner MCP App, a tester reopens an hours-old Claude conversation and finds an early widget copy marked live while the latest one is greyed out. The developer had added a fallback to the supersession election, in which widget copies broadcast keys and the newest stays active: if the server's key is slow, the widget uses client-side `Date.now()`.

The two kinds of timestamp don't mix. A server `createdAt` from a tool call made hours ago is always smaller than a fresh client timestamp. Comparing them wrongly marks whichever instance happened to fall back as live, whatever its real position in the conversation.

Any MCP App widget that falls back to `Date.now()` while waiting for its server key must tag the key with its origin, `"server"` or `"client"`, and refuse to compare a client value against a server value.